Lena hands Claude a bug report for her team's new billing repository, and nothing starts. Instead she reads: "Couldn't start the session — Claude doesn't have GitHub access to this project's repository".

Claude Code Projects (public beta) reports this message before a thread, the session Claude starts for a task, has begun. It points at the Claude GitHub App, and there are three possible causes. The app may not be installed on that repository, the app may be suspended, or it may not be linked to the GitHub account Lena connected.

If the message offers a button such as **Install on GitHub** or **Select repositories**, she clicks it; otherwise she goes through the GitHub access setup. Once access works, she asks Claude in the project conversation to start a new thread for the billing bug.